**One price line per quantity break**

A buyer who asks for prices at 1,000 and at 5,000 pieces should receive two lines, each with its own unit price, and not a single averaged or blended figure that covers both quantities. Demanding a separate line for every quantity break is the first item of the mandated bid structure in the bid-comparability reference, which belongs to the supplier-quote-request skill of the Claude for Manufacturing plugin.